Growers ask an agronomy assistant about soil, pests and irrigation, phrasing questions however they like, and the app displays Claude's replies unchanged. Its developer reasons that a tool devoted to one subject must count as limited.

A narrow subject doesn't decide the classification on Claude Platform. An offering is promptable when end customers (the developer's own customers) give open-ended instructions and get open-ended output. An assistant confined to a single field, whether legal research or crop science, remains promptable if end customers can ask in their own words and receive Claude's answers as written. Both conditions hold here. If the developer offers Enterprise Frontier Safeguards (EFS) or, on certain models, zero data retention (ZDR), each grower must be eligible when first served with it. Other growers can be served with standard data retention and human review.